The Zoom Chatbot API, which sends messages under a bot's identity, is recommended for four use cases by the `build-zoom-team-chat-app` skill in the partner-built Zoom plugin of Anthropic's knowledge-work-plugins repository. They are building an interactive chatbot, responding to slash commands, creating messages with buttons or forms, and handling user interactions. The same table leaves script notifications and automated user messages to the Team Chat API.